**Questions and answers on the Tavily plugin for Claude Code**

*What is needed before the plugin works?*
Two things are needed. The Tavily plugin, which adds web search, extraction, crawling and research skills to Claude Code, requires an API key from tavily.com. Once the plugin is installed, the user then authenticates with the Tavily CLI to get started.

*Can results be limited to certain sites or dates?*
Yes. The plugin's marketplace listing names domain filtering and time-range filtering among its key features.

*Is there only one level of search?*
No. The plugin provides multiple search depths. Ultra-fast sits at one end of the range and advanced at the other.

*Does it handle subject areas differently?*
Queries can be topic-specialized. The listing gives three topics: general, news and finance.

*In what format do results arrive?*
They are structured as JSON. The reason given in the listing is easy downstream processing, so a later step in a script or application receives structured data.

*How do these pieces fit together?*
The key and the CLI authentication come first, since they are how a user gets started. Filters, depth and topic shape what a search looks for and how deeply. JSON is the form in which the results come back. A developer gathering recent financial coverage, for example, could rely on the finance topic with a time range and then process the JSON in code.